**What a GitLab token must be able to read**

To sync plugins from GitLab into a claude.ai organization, Claude has to read the marketplace project along with any projects on that same host that the marketplace lists as plugin sources. Any of three token kinds can provide this reach: a project access token, a group access token, or a personal access token. Whichever is chosen gets created in GitLab ahead of time and is then stored in the organization's GitLab configuration, a public beta feature.